**Reuse or create: which Claude Console app a connector needs**

Picture a developer with two OAuth apps in the Claude Console, one that powers signing in with Claude on the product and one for Linked billing. To add the beta **Continue with Claude** sign-up to a connector, the right one to open is the product's sign-in app. A developer whose product has no Claude sign-in yet starts fresh, and the new app's type should be confidential client.